Imagine an operator who reviews a risky tool call and expects a Claude Managed Agents agent to do nothing further until the verdict is in. That expectation holds only in a session created without async tools, the option that lets an agent keep working while calls run. Under async tools the pending approval pauses its own call and nothing else, so a design that needs a full stop should keep `async_tools` off.